Add Federation Rule Workspace, the Claude API beta endpoint that enables a workload identity federation rule for a workspace, accepts two optional headers. The `anthropic-version` header is a string, for example `2026-10-21`. The `anthropic-beta` header is an array of AnthropicBeta values. These are separate from authentication, which requires an OAuth access token with the `org:admin` scope, sent as a Bearer value in the `Authorization` header.